Turning an existing Zoom meeting into a meeting template is done with a `POST` to `/users/{userId}/meeting_templates`, the Zoom Meetings API operation named `meetingTemplateCreate`. A `GET` request to the identical path lists meeting templates under the operation ID `listMeetingTemplates`. No other operations belong to the Templates tag, which counts two in the Zoom plugin's `meetings.md` inventory in the GitHub repository anthropics/knowledge-work-plugins.

```http
POST https://api.zoom.us/v2/users/{userId}/meeting_templates
```